**Tunnel ID and Domain of a Claude Enterprise MCP tunnel**

**Tunnel ID** and **Domain** are two values that an Owner copies from an MCP tunnel in claude.ai. The ID begins with `tnl_`, and the domain has the form `abc123.tunnel.anthropic.com`. The tunnel comes into being when an Owner of the Claude Enterprise organization opens **Organization settings > Tunnels**, clicks **Create tunnel** and enters a name. That name is permanent: there is no way to change it afterward.